A toy shop owner's approved plan mentions a product launch, a weekend sale, Instagram posts and emails, but puts no schedule around them. Stage 1 of the canva-creator skill in Anthropic's small-business plugin builds that schedule. Claude pulls content themes, channels, cadence and hard dates (launches, sales, holidays) from the brief and lays out a calendar table. A `Path` column routes every row to either Canva or text-only drafting, and every email row is tagged `Text-only` before the calendar is presented. The table's columns are Date, Channel, Path, Theme, Asset type and Caption/Subject angle.

The calendar is capped at 30 days unless the brief specifies otherwise. Scheduling conflicts are flagged up front, so if the launch and the sale put two posts for the same toy on the same day, the owner hears about it immediately.